To work out which signature on a log checkpoint belongs to which key, decode the lines that carry your organization's origin as their name and split each one after byte 4. The trailing portion is checked with the key's `public_key`. The leading 4 bytes tell you whether you have the right line. In Anthropic's beta Access Transparency transparency log, read through the Compliance API, the value those bytes must equal is the key's `key_hash`.